A summary or report of test validation studies should travel with a clinical protocol in one specific case: the trial uses a device that lacks approval or clearance for the indications being investigated. Protocol writers meet this instruction in the Study Intervention Description, Section 6.1.1, of the FDA Clinical Protocol Template included in the clinical-trial-protocol skill of Anthropic's GitHub repository anthropics/healthcare.